`/legal-clinic:cold-start-interview`, the setup command of Anthropic's `legal-clinic` plugin (repository anthropics/claude-for-legal), can be run only by the law school clinic's supervising attorney. For the setup to be valid, that person must be licensed and must be supervising students under the jurisdiction's student practice rule. If the user says they are a student, staff member or administrator, the skill directs Claude to stop the interview, not proceed, and tell the user to ask the supervising attorney to run the command. Students use a different command, `/legal-clinic:ramp`, to onboard each semester.